**Q: I've always sent my MCP server's log lines to the client with `notifications/message`. That's still the recommended way, right?**

No. Logging over the protocol with `notifications/message` is deprecated as of Model Context Protocol version `2026-07-28`. Server logging has two other routes, and your transport decides which ones are open to you:

- **Structured logs to stderr** (standard error), for servers on the stdio transport.
- **OpenTelemetry**, which works for all transports.

A local stdio server can use either route, as long as it keeps log messages off stdout, where they interfere with protocol operation. With Streamable HTTP the client does not capture stderr, so OpenTelemetry or your own server-side log aggregation is the route to take.